Henrik's holiday-rental server keeps receiving departure dates such as "15/6" and "next Tuesday" from a planning template. He looks for a way to mark the field as a date and the traveler count as a number, as he did with JSON Schema for his tools.

Model Context Protocol (MCP) prompts, the reusable templates that users invoke, work differently from tools here. Prompt arguments don't have types, and every value is sent as a string. The place to state the expected format is each argument's `description`:

```json
"arguments": [
  {
    "name": "departureDate",
    "description": "First day of the trip, as YYYY-MM-DD",
    "required": true
  },
  {
    "name": "interests",
    "description": "Comma-separated list of interests"
  }
]
```

Henrik rewrites his descriptions to spell out the date layout and the list separator. Even a numeric argument such as the number of travelers arrives as a string.